**Q: PHP dev here. We pointed our app at Claude Mythos Preview without touching any thinking options, since I assumed it's opt-in. What do we need to change?**

On Claude Mythos Preview, and on Claude 5 and later models, thinking isn't opt-in. A request that omits the `thinking` parameter (`Thinking` in the C# and Go SDKs) runs with thinking on, so the response can open with `thinking` blocks ahead of the text.

Two changes follow. First, select content blocks by their `type` instead of their position, because the first block may be thinking rather than the answer. Second, leave room for thinking in the output cap, which covers thinking and text combined. That cap is `maxTokens` in PHP and Java, `MaxTokens` in C# and Go, and `max_tokens` in the API itself.